An advisor has just confirmed four accounts for a client couple, including one titled in the name of a family trust. He worries that the next step, pulling the data, might flag the trust as the wrong client and leave it out.

In Anthropic's Claude for Financial Advisors plugin, the rules for account-only systems such as custodians guard against that. The read, meaning the request that pulls data from the system, goes out with exactly the accounts the advisor confirmed. Its dispatch, the instructions sent with the read, says two things: that the advisor confirmed these accounts, and that a title that doesn't match the household's names is not a mismatch. A trust account can belong to a household without a name match, so in his case the trust travels with the other three and the read covers all four.